Mateus, a platform developer at a staffing agency, has dozens of Claude projects to label with cost codes and doesn't want to open each one in a browser.

The Admin API can set project tags, the beta feature on Claude Enterprise plans that pairs a tag like `cost_code` with a value like `CC-1042`. With a key that has the `read:project_tags` and `write:project_tags` scopes, created by the Primary Owner, he sends:

```
POST /v1/organizations/apps/projects/claude_proj_.../tags

Header: anthropic-beta: ce-project-tags-2026-10-09

Body: {"tags": {"cost_code": "CC-1042"}}
```

The path takes the project's `claude_proj_` ID, not the ID in the project's URL, so copying from the address bar gives him the wrong identifier. The tag must already exist, because the Admin API can't create tags, and it can't yet tag the new version of projects. The API is in beta, so paths and names may change.